**New approval prompts for shell commands in Claude Code**

Permission prompts for two commands that used to run unprompted trace back to October 5, 2026. In version 2.1.290 of Claude Code, one command lost its read-only status, so the Bash tool asked before executing it; that command was `pyright`. The same release widened the set of invocations needing approval for a second command, `ps`, so additional forms of it prompted the user first.